Local counsel is required for each new country a company hires in, with no exceptions, according to the international hiring guidance in Anthropic's claude-for-legal employment-legal plugin. An expansion plan and tracker produced by the plugin do not replace that outside counsel engagement. The rule comes from the international-expansion skill, which names substituting for outside counsel as something it does not do.